Before every request, an account manager named Dele used to stop and guess whether it belonged in chat or in Cowork, and he kept a sticky note of rules for choosing. Unified Claude in Claude Enterprise removes that step. It brings chat and Cowork together into one experience, so there is nothing to pick between before starting.

Dele now begins every conversation the same way and asks for what he needs in one place. Claude decides whether the request calls for a quick answer or a bigger task, and it moves into a bigger task only when the work needs it. He doesn't have to label a request as a task.

Unified Claude isn't yet available for organizations using zero data retention for Claude Code, the HIPAA-ready configuration, or customer-managed encryption keys.